# Who does what when Claude uses a Wolfram Alpha tool

A tool is a capability that an application describes to Claude so that Claude can ask for it to be used. The Claude Cookbook recipe "Using the Wolfram Alpha LLM API as a tool with Claude" (April 3, 2024, Python) builds one around the Wolfram Alpha LLM API. Claude's queries go to that API, computed responses come back, and Claude answers the user's question from them.

The definition that Claude sees has three parts: a name, a description and an input schema.

```python
tools = [
    {
        "name": "wolfram_alpha",
        "description": "A tool that allows querying the Wolfram Alpha knowledge base. Useful for mathematical calculations, scientific data, and general knowledge questions.",
        "input_schema": {
            "type": "object",
            "properties": {
                "search_query": {
                    "type": "string",
                    "description": "The query to send to the Wolfram Alpha API.",
                }
            },
            "required": ["search_query"],
        },
    }
]
```

The description states what the tool reaches, which is the Wolfram Alpha knowledge base, and lists three kinds of work that it suits: mathematical calculations, scientific data and general knowledge questions. The schema declares one parameter, the string `search_query`, and marks it as required.

Nothing in this definition is executable. Claude does not run the tool; the application does. A small dispatcher matches the requested tool name and calls `wolfram_alpha_query`, the recipe's Python function that sends the HTTP request to Wolfram Alpha:

```python
def process_tool_call(tool_name, tool_input):
    if tool_name == "wolfram_alpha":
        return wolfram_alpha_query(tool_input["search_query"])
```

The strings `wolfram_alpha` and `search_query` appear in both the definition and the dispatcher, which is how a request from Claude finds its way to the right function and argument.